Lucía, a site reliability engineer, asks her company's existing tool for a week of hourly token usage and sees only 24 data points on the first page.

The tool calls the legacy `GET /v1/organizations/analytics/usage_report` endpoint, which is available on Claude Enterprise plans with a `read:analytics` API key. There, `bucket_width` sets the size of each time bucket: `1d` (the default), `1h` or `1m`. The `limit` parameter, at least 1, is the most buckets one page can hold, and its default and cap follow the width. For `1d` the default is 7 and the maximum 31, for `1h` they are 24 and 168, and for `1m` they are 60 and 256. A week has 168 hours, so Lucía can fit it on one page:

```
GET /v1/organizations/analytics/usage_report?starting_at=2026-03-02T00:00:00Z&ending_at=2026-03-09T00:00:00Z&bucket_width=1h&limit=168
```

New integrations belong on `GET /v1/organizations/analytics/usage`.